Emptying a classic project (a claude.ai project that bundles chats) is what lets a Compliance API project delete succeed after a 409 about attached chats. Every chat is either moved out from claude.ai or removed with `DELETE /v1/compliance/apps/chats/{claude_chat_id}`, and the project delete is then sent again. To find the chats, a Claude Enterprise organization calls `GET /v1/compliance/apps/chats?user_ids[]={user_id}&project_ids[]={project_id}`. Because `project_ids[]` does not work without one or more `user_ids[]` values, the user IDs are enumerated through List organization users.